# How the review instructions of the Anthropic SDK for PHP are organized

The GitHub repository anthropics/anthropic-sdk-php holds the Anthropic SDK for PHP, which gives PHP applications access to the Claude API. Its REVIEW.md file instructs code reviewers with two kinds of list: issues to report as "Important", alongside functional bugs, and issues not to report.

A generator writes most of REVIEW.md. Rules for reviewing the repository's hand-written code go in one section, titled "This repository's own rules", and a change anywhere else in the file belongs in the generator. The same division between generated and hand-written material applies to the code. The generator writes `src/Core/Concerns/SdkModel.php` and `src/Core/Conversion/`, so a change to either is reported as Important.

Among the general rules, three concern whether a pull request (PR) stays within what it declares and what the repository allows. A violation of the repository's `CLAUDE.md` is Important, and the reviewer quotes the rule that was broken. A new public name, parameter or option is Important when the PR description does not list it. A behavior change is Important when it still applies with the PR's feature switched off.

The repository's own section also names two patterns that reviewers leave alone. The first is an `@internal` helper class declared in the file of its only user, which goes unreported unless it names a class from an optional package. The second is an `assert()` whose only job is to narrow a type for PHPStan, provided the code already guarantees the value.